While watching an agent tidy up a furniture shop's product catalog, a developer sees it editing the wrong category. He wants to stop it and type a correction that spans several lines.

He is in the terminal view of `ant beta:sessions connect <session-id>`, the `ant` CLI command that attaches to an existing Managed Agents session. Its keys map to session events:

| Key | Action |
|---|---|
| Esc | Interrupts the running agent with `user.interrupt` |
| Enter | Sends the input as a `user.message` |
| Alt+Enter or Ctrl+J | Inserts a newline |

He presses Esc first, then writes the correction, breaking lines with Alt+Enter or Ctrl+J because plain Enter would send the text at once. When the message is complete, Enter delivers it. Ctrl+C would have been the wrong key for stopping the agent, since it detaches the terminal and the session keeps running.